Museum archivist Helene had a colleague send hundreds of caption requests to Claude as one group. Looking at the downloaded file, she sees an ID at the top level of each line but no caption beside it, and she wonders where Claude's answer sits.

In Message Batch results from the Claude API, the answer is nested inside the line's `result` field. A request that was processed successfully has a `BetaMessageBatchSucceededResult` there. Its `type` is `"succeeded"`, and the model's output is in a field named `message`, of type `BetaMessage`. Results of the other types (`"errored"`, `"canceled"` and `"expired"`) do not have that field, so code should check `type` before reading it. In plain Python:

```python
import json

with open("results.jsonl") as f:
    for line in f:
        item = json.loads(line)
        if item["result"]["type"] == "succeeded":
            print(item["custom_id"], item["result"]["message"])
```